Running the claude-for-manufacturing morning plant pulse a second time for the same day overwrites that day's stored record. The record is an `ArtifactData` document in `pulse_days`, and its document key joins the site name and the date in the pattern `<site>_<YYYY-MM-DD>`. For the Fairview site on 30 August 2026 the key looks like this:

```yaml
record_key: Fairview_2026-08-30
```

The pulse day record contract calls this required field `record_key`.